**Update Bundle Repositories removes what you leave out**

Update Bundle Repositories, in the beta Claude Tag API for Claude Enterprise organizations, accepts a Bundle's write access list (`repositories`), its read-only list (`read_only_repositories`), or both. Every entry missing from a list that you send is removed, and that includes entries a person added in claude.ai. If you maintain your own copy of a list, call Get Bundle Repositories first and merge in the entries to keep before you send the update.